**Testing a new Agent Skill with Claude B**

Claude B is a fresh Claude instance with a newly created Agent Skill (a `SKILL.md` instruction package) loaded. Use it on related use cases and watch three things: whether it finds the right information, whether it applies rules correctly, and whether it handles the task successfully. When it struggles or misses something, return with specifics to Claude A, the instance that authored the Skill, so that the instructions can be revised.